**Could someone show the actual JSON for telling web fetch to ignore links that come out of my `run_code` tool?**

In your Messages API request, add an `"except"` filter under `client_tool_results` in the `url_sources` parameter, and keep `run_code` defined in the same `tools` array:

```json
{
  "tools": [
    {
      "type": "web_fetch_20260318",
      "name": "web_fetch",
      "url_sources": {
        "client_tool_results": {
          "type": "except",
          "tools": [{ "type": "tool_reference", "name": "run_code" }]
        }
      }
    },
    {
      "name": "run_code",
      "description": "Run Python code and return its output",
      "input_schema": {
        "type": "object",
        "properties": { "code": { "type": "string" } },
        "required": ["code"]
      }
    }
  ]
}
```

This removes only that one tool as a URL source. Your other client tools may also echo text Claude wrote, in an error message for instance. To exclude every client-side tool result, use `"client_tool_results": {"type": "none"}` instead. Microsoft Foundry deployments hosted on Azure support only `web_fetch_20250910`, which also accepts `url_sources`.